**Which cache miss reasons actually point at something in my request?**

Only the four whose names end in `_changed`. When a Claude API response carries a non-null `cache_miss_reason` in its `diagnostics` field, the cache diagnostics result falls into one of two groups.

The first group is `model_changed`, `system_changed`, `tools_changed` and `messages_changed`. Each identifies the first point at which this request diverged from the one you referenced with `previous_message_id`.

The second group is `previous_message_not_found` and `unavailable`. For these, no comparison was produced, so they locate no divergence. Branch on `type` before you act: a `*_changed` value gives you a place to fix, while the other two leave the question open.